**Wrong key or wrong address: two Analytics API access errors**

A usage or cost request accidentally sent to the Compliance API's address fails in a way that no new key can fix. It has to go to the Claude for Government Analytics API (beta) at `/gateway-api/v1/organizations/analytics/usage` or `/gateway-api/v1/organizations/analytics/cost`. The signs are a 404 `no such Compliance API endpoint` or a 403 `missing_scope` for `read:compliance_activities`. A different key is the answer only to the other case, where you need one created with **Usage and cost reports** on the organization's **Admin API keys** page. That case appears as a 403 `missing_scope` for `read:analytics`.